**Q: A colleague says Claude API user profiles show whether Anthropic has taken action against an end user, but my responses have no such field. What am I missing?**

Check your beta header first. The `UserProfile` object has an `enforcement_actions` array that lists the enforcement actions open on the profile, plus an `enforcement_status` field giving Anthropic's overall enforcement status for it. Both fields are absent under `user-profiles-2026-09-04` and earlier beta headers, so a request using one of those gets neither.

Treat a missing field and an empty array differently. When `enforcement_actions` is present and empty, no action is open on that profile. When the field is missing because of an older beta header, the response tells you nothing about enforcement.